Before any status update is drafted, an incident needs a severity rating, a picture of which systems and users it touches, and people placed in roles. Those three steps (rating it SEV1-4, identifying what and who is affected, and assigning IC, comms and responders) make up Triage, the first phase of the incident-response skill in Anthropic's Engineering plugin. Three more phases follow it: Communicate, then Mitigate, then Postmortem.